**We run on Claude Platform on AWS. Do I stream a session thread's events with the same URL and API key as on Anthropic's API?**

The host and the authentication both change. For the beta Stream Session Thread Events endpoint, Claude Platform on AWS uses a regional `aws-external-anthropic` host and AWS SigV4 request signing:

```bash
curl https://aws-external-anthropic.$AWS_REGION.api.aws/v1/sessions/$SESSION_ID/threads/$THREAD_ID/stream \
    -H 'anthropic-version: 2026-10-21' \
    -H 'anthropic-beta: managed-agents-2026-04-01' \
    --aws-sigv4 "aws:amz:$AWS_REGION:aws-external-anthropic" \
    --user "$AWS_ACCESS_KEY_ID:$AWS_SECRET_ACCESS_KEY" \
    -H "x-amz-security-token: $AWS_SESSION_TOKEN" \
    -H "anthropic-workspace-id: $ANTHROPIC_AWS_WORKSPACE_ID"
```

The access key pair goes in `--user`, the session token in `x-amz-security-token`, and the workspace ID in the `anthropic-workspace-id` header. The path after the host and the version and beta headers match the Claude API request.